Hana coaches runners online and knows what she wants from her income spreadsheet: tiny graphs beside the numbers, a quick way to pull up one athlete's invoices, and a note wherever a figure needs explaining. She assumed she would have to add all that by hand.

She can instead name each feature in her prompt to Claude when she uploads her invoice file. For example: "Add sparklines and data visualizations showing trends over time. I want to be able to filter and sort to find specific invoices. If you notice nuance in the data, leave cell comments for more context."

Sparklines are small inline trend charts, and cell comments are notes attached to individual cells. Because sparklines are an advanced feature, Hana should also mention the Python package xlsxwriter in the prompt, which enables them in spreadsheet files.